**Q: I'm an engineer, so I'm curious about the developer side. What are T. Rowe Price's developers doing with Anthropic's products, and who uses what they build?**

They work with Claude Code. Developers at T. Rowe Price, a global investment management firm, use it to build and improve tools that support the firm's investment and operating teams, so the work covers creating tools as well as making them better. Tool building is one of three areas of the investment process where the firm was using Claude as of its September 10, 2026 announcement with Anthropic. The other two, research and multi-step processes, rely on Claude Cowork.